**`type_` in a TypeScript browser driver**

`type_` is the TypeScript spelling of the browser toolset's `type` member. It applies when you write a driver, a subclass of `BetaAbstractBrowserToolset20260801`, for the beta browser toolset in Anthropic's TypeScript SDK. Members are the browser actions that Claude can call. Like every other member, `type_` has to be declared as a class method. An arrow-function field doesn't work, since the SDK discovers members by looking at the prototype.